Before her logistics firm built a shipment-tracking assistant on the Claude API, Priya, who runs procurement, was asked by a colleague to locate Anthropic's data processing agreement so it could be filed with the other vendor paperwork. She expected to request it as a standalone contract.

The document she wants is Anthropic's Data Processing Addendum (DPA). Anthropic automatically incorporates the DPA into its Commercial Terms of Service, so the addendum is already part of those terms. This arrangement concerns Anthropic's commercial products, such as Claude for Work and the Claude API. Priya can view the DPA through the link in Anthropic's Privacy Center article on viewing and signing it. If her firm instead reached Claude through a third-party platform or service provider, that platform's terms of service would govern the use.